**Agent loop review for Claude Opus 5.6: what would you test first?**

*Long-running agent, context editing enabled, server tools plus our own client tools. Coming from Opus 5.5.*

Test two things.

First, result saving. Context editing, a beta feature, can clear old tool results from the conversation. Claude Opus 5.5 receives a warning before that happens, and Claude Opus 5.6 gets none. Confirm that your agent stores the results it needs before they're cleared.

Second, mixed tool calls. Claude Opus 5.6 calls server tools and client tools within a single response more often than Claude Opus 5.5 does. Since you use both kinds, check that your tool loop handles such a response correctly. Neither difference necessarily produces an API error.